**Shipping large reference material without filling the context window**

A developer who wants Claude to have a complete set of API docs, a long collection of examples or a large dataset within reach may worry about context usage. Files that sit unread on the filesystem use zero context tokens, whatever their size, and they start counting only once Claude opens them. That behavior is what lets an Agent Skill, a directory of instructions and files that Claude reads on demand, bundle comprehensive resources with no up-front context penalty.